Two new hires at a mobile app agency install Claude Code on the same morning. Yusuf is sent to a browser to sign in. Claire is asked about a key and never sees a login prompt. Yusuf thinks he missed a step.

Both paths are normal. The standard way to log in after installing Claude Code is to start it and follow the browser prompts:

```bash
claude
```

Claire's machine already had the `ANTHROPIC_API_KEY` environment variable set. Claude Code asked whether to use that key, she approved it, and Claude Code then skipped the login prompt. Skipping depends on both conditions: the variable is set, and the user approves the key when asked. Yusuf has no such variable, so he signs in through the browser.